**The Covered Model retention rule follows the model**

The 30-day retention requirement is attached to Covered Models (Claude Opus 5.6 and the 5, 5.1 and 5.2 versions of Claude Fable and Claude Mythos) on every platform that offers them, unless the organization qualifies to use them with zero data retention. What varies is custody:

- **Claude API, including Claude Platform on AWS:** Anthropic handles the retained data.
- **Amazon Bedrock and Google Cloud's Agent Platform:** the retained data stays inside the cloud provider's environment, and that platform's documentation has the enablement steps.